**`traceparent` sampled flag and span completeness**

The sampled flag in the `traceparent` header lets a caller control whether a Claude API request has OpenTelemetry spans: turning the flag off leaves that request's spans out. This is one of two reasons that spans shouldn't be relied on as a complete record of API usage. The other is that span delivery is best effort. The Usage and Cost Analytics API also counts requests without spans.